One run for the server, then one run per environment for sandboxes: that is the count of `helm upgrade` commands when an old self-hosted Claude Managed Agents release is redeployed on Kubernetes. All of them use `--wait`, and the sandbox runs start only once the server run has succeeded. Each environment supplies its own Helm release name, namespace and sandbox values file. Autoscaled deployments need separate steps, as the ordinary command leaves stopped servers stopped. The charts are `kubernetes/server/chart` for the server and `kubernetes/chart` for sandboxes.